# Questions and answers: the impact of Claude Code at Rakuten

The answers below report claims made in Anthropic's customer case study on Rakuten.

**How much faster did Rakuten ship new features?**
Average time to market for new features went from 24 working days to 5 days for engineering teams using Claude Code. The case study gives this as a 79% reduction.

**What does the 99.9% accuracy figure describe?**
It comes from Claude Code's seven-hour implementation of an activation vector extraction method in vLLM, an open-source library. Measured against the reference method, the implementation reached 99.9% numerical accuracy.

**Was that result the only thing that persuaded Rakuten's leadership?**
No. Leadership was convinced that Claude Code could transform its development process by that breakthrough combined with Anthropic's commitment to responsible AI, which aligned with Rakuten's own values.

**Is Claude Code limited to engineers at Rakuten?**
It is not. "We asked non-engineers to use Claude Code as well," said Yusuke Kaji, General Manager of AI for Business. He credited the terminal interface with letting people in non-technical roles contribute to coding projects without directly editing code. He added that Claude Code acts as a safety guardrail when it has appropriate context and coding guidelines.

**What larger project followed?**
Machine Learning Engineer Kenta Naruse was building what he and the case study call an "ambient agent." It splits complex tasks into 24 parallel Claude Code sessions, each working on different aspects of updating Rakuten's massive monorepo. Manual completion of that project would typically take over a month.